**Q: Claude API beta computer toolset: how is a keyboard shortcut like Ctrl+S expressed?**

Through the `key` action, which presses a key or key-combination on the keyboard. Modifiers are joined to a key with "+", so that shortcut is written "ctrl+s". Other examples of the syntax are "alt+Tab" and, with two modifiers, "ctrl+shift+Escape". In the Claude API beta Messages reference, the call is a tool use block with `name: "key"` and `toolset_name: "computer"`, and its input type is `BetaComputerKeyInput`. The key or combination goes in the input's `text` string:

```json
{"text": "ctrl+shift+Escape"}
```